**Q: When a client calls one of my MCP tools, what in the Rust SDK hands me the arguments it sent?**

That job belongs to `Parameters`. In `rmcp`, the Rust SDK for the Model Context Protocol (MCP), `Parameters` unwraps the arguments that a client sends to a tool. A tool is a function the LLM can call, with user approval, such as `get_alerts` or `get_forecast` in the MCP weather tutorial. `Parameters` lives in the `handler::server::wrapper` module:

```rust
use rmcp::handler::server::wrapper::Parameters;
```

The weather tutorial, which uses `rmcp` 3.4, imports it as part of a larger `use rmcp::{...}` block. It deals with the input side of a tool call; the schema for a tool's results comes from a different item, `schema_for_output`.